`BetaRunnableTool` describes one executable tool for the beta tool runner in the Claude API's C# SDK. It has a `Name`, a `Definition` and a `Run` delegate. The `Definition` is a `BetaTool` holding `Name`, `Description` and `InputSchema`. `Run` is an async delegate that takes `toolUse` and `cancellationToken` and reads arguments from `toolUse.Input`. Give the tool to `client.Beta.Messages.ToolRunner(new MessageCreateParams { ... }, [tool])` and then call `await runner.RunUntilDoneAsync()`. In this example, `CallExternalWeatherService` is application code.

```csharp
var getWeatherTool = new BetaRunnableTool
{
    Name = "get_weather",
    Definition = new BetaTool
    {
        Name = "get_weather",
        Description = "Get the current weather in a given location.",
        InputSchema = new InputSchema
        {
            Properties = new Dictionary<string, JsonElement>
            {
                ["location"] = JsonSerializer.SerializeToElement(new { type = "string" }),
            },
            Required = ["location"],
        },
    },
    Run = async (toolUse, cancellationToken) =>
        await CallExternalWeatherService(
            toolUse.Input["location"].GetString()!,
            cancellationToken
        ),
};
```